**Is there a worked example of a Claude agent that reasons during a multi-step job? I'm fairly new and prototyping a stock-tracking assistant. I'd like it to stop and consider each tool result before acting again, and not start from zero when the user sends a follow-up.**

Both behaviors are possible on the Claude API with thinking, the feature that lets Claude reason as part of producing a response. An agent built this way can reason between tool calls, and it can keep that reasoning from one turn of the conversation to the next. Your use case is close to the one Anthropic chose for its demonstration: the thinking example "Build an agent that thinks across tool calls" constructs a small inventory agent that does both things.